Changes made by a Claude Code cloud session on a GitHub Enterprise Server (GHES) repository arrive as commits pushed to a branch on the instance. The session gets the code by cloning it from GHES. While the work is underway, a developer on a Team or Enterprise plan whose organization has connected its GHES instance can follow the session's progress in the browser at claude.ai/code.